**The Admin API told me a workspace "can't move" to my own storage. It's an older zero-retention workspace. Now what?**

Create a new workspace with the bucket already attached. Normally, attaching an activated Cloud Storage bucket through the Admin API to a workspace on Legacy Zero Data Retention (ZDR) moves that workspace to Enterprise Frontier Safeguards (EFS), which is in beta. When the request fails and its `message` says the workspace can't move to your own storage, send your `inference_data_privacy` settings in a Create Workspace request instead. The new workspace uses EFS even if your organization has Legacy ZDR.

On Claude Models on Google Cloud (Anthropic managed), talk to your Anthropic account team before attaching, because a Legacy ZDR organization's Sealed Safety Data might go to Anthropic-managed storage at first.